**Allowed domains: adding a Go module's code host in a Claude Code cloud environment**

The **Allowed domains** field of an Anthropic-hosted Claude Code cloud environment with **Limited** network access may need a second entry when you fix a failed Go module download. Besides the module's own host, such as `go.example.com`, add the host that holds the module's code if it is a different one. Then start a new session, which runs the updated setup script containing your `GOPRIVATE` line, and retry the download.